**The `!scheduled` command in Claude Tag**

`@Claude !scheduled` lists the routines in a channel. Routines are the recurring tasks that Claude runs on a schedule in Claude Tag. A plain question gets the same list:

```
@Claude what routines do you have set up in this channel?
```

Anyone in the channel can use either form. Listing is also the way to confirm that a newly created routine matches what you meant to set up.